**Q: How do I watch a multiagent Claude Managed Agents session live? I want to log when helpers start, when they report, and when to quit listening.**

Open the session's event stream and branch on `ev.type`. Three event types in the Managed Agents beta cover what you want. `session.thread_created` means a thread was spawned, and `ev.agent_name` says for whom. `agent.thread_message_received` means a teammate reported back, identified by `ev.from_agent_name`. `session.status_idle` is your cue to stop the loop.

```python
BETAS = ["managed-agents-2026-04-01"]

with client.beta.sessions.events.stream(session.id, betas=BETAS) as stream:
    for ev in stream:
        if ev.type == "session.thread_created":
            print(f"[spawn] {ev.agent_name}")
        elif ev.type == "agent.thread_message_received":
            print(f"[report] {ev.from_agent_name} returned")
        elif ev.type == "session.status_idle":
            print("[done]")
            break
```

If the coordinator has an advisor model, that model's guidance arrives through the same message event, with `from_agent_name` set to `"anthropic.advisor"`.